Teams that learn an API's rate limits only when production requests fail are stuck in trial and error. Reading and analyzing the API documentation ahead of deployment avoids this, because it helps reveal where the thresholds sit, when the limits reset, and whether requests are counted per user, per IP or per API key. This advice comes from the FAQ of Anthropic's October 27, 2025 article "How to integrate APIs seamlessly."